**Deployed our mod through managed settings. How do I tell whether it really runs first?**

On the machine in question, start Claude Code with `claude --debug` and search the debug log for the mod's id (plugin name, `@`, marketplace name). For a mod with the id `acme-guard@acme-tools`, find the line `hooks module acme-guard@acme-tools loaded` and read its tier.

With `tier prepend`, the mod counts as your organization's and runs first. With `tier user`, Claude Code is treating it as a user's mod, and a second line shows that the `prependPlugins` list passed over it:

```text
prependPlugins names acme-guard@acme-tools, which is not an enabled managed plugin with a hooks module; skipped
```

To learn why it counts as a user's, look for a line that starts with the id and `is enabled by managed settings, but`.